**Amazon Bedrock's supported models for async compaction**

Amazon Bedrock provides background compaction in beta through the Messages API; the feature writes a summary while the conversation continues and swaps it in on arrival. Supported there:

- Claude Fable 5.1, Fable 5
- Claude Mythos 5.1, Mythos 5
- Claude Opus 5.5, Opus 5, Opus 4.8, Opus 4.7
- Claude Sonnet 5.5, Sonnet 5
- Claude Haiku 5.5

Amazon Bedrock (bedrock-runtime) is a separate entry with a different set of models, so the two lists are not interchangeable.